`RUN test -r /etc/terminfo/d/dumb` closes the shell setup in a custom sandbox Dockerfile for self-hosted Claude Managed Agents workers, and it stops the build if the terminal description is absent. The whole block belongs before any `USER` line:

```dockerfile
ENV histchars=
RUN printf '\nset disable-completion on\n' >> /etc/inputrc
ENV INPUTRC=/etc/inputrc TERMINFO=/etc/terminfo HISTFILE=/dev/null
RUN test -r /etc/terminfo/d/dumb
```

The path `/etc/terminfo` fits Alpine with `bash` installed. For a different base image, change the directory in the `TERMINFO` setting and in the test line.